# Symptom table: computer use problems fixed without changing executor code

Some failures in a computer use agent come from the prompt or the session routine rather than from the code that moves the mouse. The table applies to the Claude API's `computer_toolset_20260801` toolset running on a supported model such as Claude Opus 5.5.

| Symptom | What to change |
| --- | --- |
| The model doesn't call `zoom` for tiny text. | Ask about one region or element instead of the entire screen. |
| A dropdown or scrollbar resists mouse movements. | Prompt the model to use keyboard shortcuts. |
| Clicks are less accurate than you expect. | Move the instruction text ahead of the screenshot image. |
| A feature from an earlier session is broken and code review didn't notice. | Run end-to-end verification when each session begins. |

**Small text.** `zoom` is the member tool that returns one area of the display at full resolution. Claude Opus 5.5 uses it when asked about small text or specific elements that aren't legible at the screenshot's default resolution. "What is on screen?" is too broad. "What does the status bar at the bottom of the editor say?" names a target.

**Awkward controls.** Dropdowns and scrollbars are examples of elements that can be tricky to manipulate by mouse. An instruction such as "Use the keyboard to choose the font size" steers the model to the workaround.

**Block order.** In the `content` array of a user turn, text should precede the image, because supplying the target description before the image is processed improves click accuracy.

**Regressions.** For agents spanning several sessions, checking only after implementation is not enough. Browser-based checks find breakage that code-level review alone misses, a topic expanded in Anthropic's article "Effective harnesses for long-running agents."